**My understanding is that when I reserve through the DirectBooker plugin in Claude, the booking is still made with the hotel, so my loyalty status counts. Is that right?**

Yes, that matches how DirectBooker describes it. With the plugin, you book directly with the hotel on the hotel's official website. DirectBooker says this gets you the direct rate and lets you "keep everything you've earned," which it spells out as points, elite status and benefits, and exclusive member offers. Those benefits are DirectBooker's own claim, made in its Claude marketplace listing, and the company ties them to the fact that the reservation goes through the hotel's own site.